An engineer at a property-management startup is writing a setup checklist for an agent that will reconcile maintenance invoices in the background. She wants to know what must be in place before the first call goes out.

For Claude Managed Agents, Anthropic's managed agent harness now in beta, two items apply to every setup. The first is credentials, either for the Claude API or for a cloud platform that offers Managed Agents: Amazon Bedrock, Claude Platform on AWS, or Claude Models on Google Cloud (Anthropic managed). The second is a beta header on each request to a Managed Agents endpoint, not just the first one. Its value is `managed-agents-2026-04-01`, and the SDK and the `ant` CLI set it for her. With cloud or self-hosted sandboxes, her organization must also not have HIPAA readiness enabled.